**Building a reusable tool for a task that repeats**

Work that comes around again, such as reviewing monthly expenses, is a good candidate for a tool that is made a single time and opened whenever it is needed. A request like "Build an interactive dashboard that lets me input monthly expenses and see a breakdown" gets such a tool from Claude on any plan. The result is an interactive artifact. Paid-plan users find it again in the Artifacts tab, and Free-plan users return to the original conversation to reach it.